**`$.http.fetch` in the Claude Code mods API**

`$.http.fetch(url, init)` is the network request method of the mods API, the `$` object that every hook in a Claude Code mod receives first. It works over `http` or `https`. The call resolves once the response body has been read, and the value is an object with four fields: `status`, `ok`, `headers`, and `text`.

```javascript
// Inside a hook
const { status, ok, headers, text } = await $.http.fetch(url, init)
```